**My extraction prompt says "return null if the field is missing." Isn't that sufficient with structured outputs on Claude Sonnet 5.6?**

A prompt instruction alone won't do it. When your schema requires a value that isn't in the input text, Claude Sonnet 5.6 can invent one or fail to match the schema. This holds for structured outputs and for strict tool use. The schema itself must permit `null`, for instance through a `{"type": "null"}` branch inside `anyOf`:

```json
{
  "anyOf": [
    { "type": "string" },
    { "type": "null" }
  ]
}
```

Apply this to each value that might be absent from your input. Use the `anyOf` form rather than `nullable`, a nonstandard keyword that should be replaced on Claude Sonnet 5.6.